**Version ID or timestamp when deleting a skill version in the Claude API**

A value such as "1759178010641129" at the end of a skill deletion URL is a Unix epoch timestamp. The Claude API addresses skill versions this way for requests that include the `skills-2025-10-02` beta header. Requests without that beta header point to the version with its version ID. Whichever form applies, the value is a string that occupies the last segment of `DELETE /v1/skills/{skill_id}/versions/{version}`, which is the `version` path parameter of the Delete Skill Version endpoint.